**Q: I'm trying to add HealthEx from the Claude app on my phone and getting nowhere. What am I missing?**

The first-time setup of the HealthEx connector, which links Claude to your health records, can't be completed in the Claude Mobile app. Use Claude.ai or the Claude Desktop App. For an individual Claude user, the steps are:

1. Open Settings > Connectors.
2. Find "HealthEx" in the list.
3. Click "Connect".
4. Decide whether to give Claude permission to access HealthEx.
5. Follow HealthEx's instructions to finish CLEAR-powered identity verification and give your explicit, revocable consent.

No clinical records are retrieved until the verification and consent in step 5 are done.